**Max time for a WebFetch download in Claude Code? Can it be changed?**

Five minutes by default, or `300000` milliseconds. On Claude Code v2.1.268 or later, `CLAUDE_CODE_WEBFETCH_DEADLINE_MS` sets this upper bound on how long the WebFetch tool waits for a page to download. The clock includes any redirects that WebFetch follows, and a download still incomplete at the limit fails with a deadline error.

To allow ten minutes:

```bash
export CLAUDE_CODE_WEBFETCH_DEADLINE_MS=600000
claude
```

Set it to `0` to remove the limit. Only plain digits are accepted, so a decimal or a spelling such as `10m` leaves you on the five-minute default.